Which Claude Code component is present at a given moment depends on its loading rule. Anthropic's article "How Claude Code works in large codebases" lists them. Always available after configuration: plugins, MCP servers (connections to external tools and data) and LSP, the language server protocol integration, which is reached through the plugin layer. Loaded in each session: the CLAUDE.md file. Run when an event fires: hooks. Brought in on demand when the task makes them relevant: skills. Started only when invoked: subagents, separate Claude instances that Anthropic classes as a delegation capability, not as a configured extension point.